The tenant-scope rules in Anthropic's Small Business plugin, four rules that treat a connected document store as not the owner's by default, govern `grant-rfp-writer` first, for past submissions taken from Drive or M365. Eight other skills link the same four rules at their first read: `proposal-builder`, `contract-review`, `job-post-builder`, `hiring-screener`, `inbox-manager`, `speed-to-lead`, `outreach-composer` and `invoice-chase`.